Channel memory is where Claude Tag, Claude working in a Slack workspace, saves standing instructions for a channel. You set one by telling Claude in that channel, the way you would ask anyone on the team:

```text
@Claude remember for this channel: keep replies short, and always include a link to the source.
```

The saved instruction applies to everyone's threads in the channel, not only to those of the person who set it.